**A gcloud access token for the enrollment URL request**

The command `gcloud auth application-default print-access-token` prints an access token, and on Google Cloud (Anthropic managed) that token fills the `Authorization: Bearer` header of an empty-bodied POST under `locations/global/claudeOrganization/invoke`:

```bash
curl https://claude.googleapis.com/v1/projects/$ANTHROPIC_GOOGLE_CLOUD_PROJECT/locations/global/claudeOrganization/invoke/v1/user_profiles/$USER_PROFILE_ID/enrollment_url \
    -X POST \
    -H 'Content-Length: 0' \
    -H 'anthropic-version: 2026-10-21' \
    -H "Authorization: Bearer $(gcloud auth application-default print-access-token)"
```

That request is the Google Cloud form of Create Enrollment URL from the beta User Profiles API. Enrollment URLs are described as Verification Portal links from Claude Platform on AWS, and an action URL should be created on the Claude API.